Whether Claude is reached through Microsoft Foundry, Claude Models on Google Cloud (Google managed or Anthropic managed), Claude Platform on AWS, Amazon Bedrock or the Claude API itself, an application can ask for a conversation summary at a time it picks. Callers on `bedrock-runtime` do so with the InvokeModel API and place the beta in the body of the request. The capability is on-demand compaction, identified by the beta `compact-2026-09-04`, and its status on all of these platforms is beta.